A supervising attorney who needs to set supervision style, jurisdiction or practice areas for the whole legal-clinic plugin should run `/legal-clinic:cold-start-interview`. The guide-authoring skill is the wrong tool for that job, since its guides apply per practice area rather than globally. It is also the wrong tool for producing a client draft, because its file is supervisor-facing configuration and never student work product. That guide-authoring skill is `/legal-clinic:build-guide`, and both commands come from Anthropic's claude-for-legal repository.